**The raw Claude API JSON has `"error_code": "enforced_spend_limit_reached"`. What shape does that value take once an SDK has parsed it?**

An error code names one specific cause within an error `type`, and each SDK represents it in its own way.

In Java, `errorCode()` and `type()` each return an `Optional`, so unwrap the value before using it. In Ruby, `error_code` and `type` are symbols, which means that you compare them with symbols. Go supplies one constant per code, and Rust supplies `ErrorCode` values:

```go
apierr.ErrorCode() == anthropic.ErrorCodeEnforcedSpendLimitReached
```

```rust
CallError::Api(error) if error.error_code() == Some(&ErrorCode::EnforcedSpendLimitReached)
```

The Messages API adds this code to a spend-cap 429, but other APIs, such as Claude Managed Agents, don't. When a code is absent or unfamiliar, handle the error by its `type` or HTTP status.